**Claude API beta organization analytics: the Get Chat Project Usage endpoint**

*I'd like to see how busy each chat project in our organization was on one particular day. Does the Claude API offer that broken down by project?*

It does, in the beta organization analytics part of the Claude API. The endpoint is named Get Chat Project Usage, and you call it with a GET request:

```
GET /v1/organizations/analytics/apps/chat/projects
```

The response reports activity per project for a given day. Results use cursor-based pagination, meaning they come back in pages and a cursor marks your position, so you follow it to retrieve the next page. Keep in mind that the endpoint belongs to the beta API.